**Q: How do I lock a channel's reply mode so nobody flips it from Slack? Someone told me Claude Tag's read-only mode handles that.**

Read-only mode doesn't cover this setting. A channel's `reply_mode` (shown in claude.ai as **How Claude participates**) is changed by people as well as by the Claude Tag API. When a person chooses a mode in Slack or claude.ai, that choice replaces the stored value, and this holds even in Claude Tag read-only mode.

Suppose your script stores `{"type": "automatic"}` and a channel member later selects **Only when @-mentioned**. The stored mode is now `mention_only`. Read the channel again whenever you need its current mode, because your last write may have been replaced. The API is a beta for Claude Enterprise organizations only.